**Prompt injection and data exfiltration: the main risks of Claude skills**

Prompt injection and data exfiltration are the most significant risks of using skills, the packages of knowledge and workflows that extend Claude. Prompt injection allows Claude to be manipulated into executing unintended actions. Data exfiltration is caused by malicious package code or prompt-injected data leaks. Skills may include third-party packages and software, or instruct Claude to install them for use in a task. Anthropic has implemented several mitigations, but you should install skills only from trusted sources.